**Q: So the customer version that Claude for Manufacturing prepares is basically a short summary of our internal 8D?**

No. The root-cause-capa skill in Anthropic's Claude for Manufacturing plugin states that "Redaction is not summarisation", and warns that sanding off anything uncomfortable yields a document that says nothing and satisfies no one. The customer version of the 8D, the root-cause and corrective-action report, keeps:

- the requirement that was violated
- the condition found, with its measurements
- the affected quantity, and the containment across the locations that touch the customer
- the root cause, with its confidence
- the corrective and preventive actions
- the dates